Credential-paired routing is an exception to how Claude Code merges the managed `env` block. Ordinarily, in v2.1.223 or later, environment variables merge per key across server-managed settings (fetched from Anthropic) and endpoint-managed settings (MDM or a managed settings file). When a source pairs routing variables with a credential key that is read only from the selected source, such as `apiKeyHelper` or `otelHeadersHelper`, those routing variables count only if that source is the one Claude Code selects.